**Centralized Management and Admin API key scope**

Centralized Management has been out of beta since December 8, 2026. It lets you create Admin API keys at admin.claude.com that work across all the organizations of a parent organization. Two conditions apply: the parent organization is enrolled, and it includes a Claude Enterprise organization. New Admin API keys from claude.ai and the Claude Console cover one organization, while existing keys keep their access.